**Questions and answers: controlling expensive resources in a Claude Code migration**

These answers reflect Anthropic's guide "How Anthropic runs large-scale code migrations with Claude Code," dated July 16, 2026.

*Where do the tokens go?*
Token spend concentrates in the loops, where agents implement, review and fix code, so Anthropic says to design them deliberately.

*Should the largest model do all the work?*
No. According to Anthropic, smaller models cope well with the high-volume implementation fan-out. Reserve the largest model for reviewers and for anything that writes rules other agents will follow. Mike Krieger, for example, used Claude Sonnet when he fanned out 12 subagents for his main Python-to-TypeScript migration.

*Who rebuilds the binary when many agents are fixing tests?*
In step 6, the behavior-matching step, only the build daemon may do so. Fixer agents write patches, and the daemon collects them into a batch, rebuilds a single time, re-runs the affected tests and returns the results. The most expensive operation is thereby serialized rather than triggered independently by multiple agents.

*When is human time needed most?*
At the start. Anthropic advises front-loading the human hours, because the rulebook of translation rules and the stress test of those rules are the most time-consuming parts. Later work is mostly queues burning down.

*How should the work queue track progress?*
It should be mechanical and resumable. A task counts as done when "the output file exists on disk."